**Q: I'm building an internal admin tool in C# and want the user profile list alphabetized. Do I have to sort it myself? And when did rate limit lists get paging?**

Both came in version 12.45.0 (2026-09-01) of the Anthropic C# SDK. That release added sorting of the user profile list by name with `order_by=name`, so the list can be requested in name order. It also added pagination on the organization rate limit list endpoints.

The same version brought two more additions that an admin tool may use: support for organization compliance settings in the Admin API, and an `external_user_onboarded_at` field on user profiles.